`ReviewExpiryDays` (Terraform: `review_expiry_days`) does two jobs in a customer-owned Amazon S3 bucket for Enterprise Frontier Safeguards (EFS), which is in beta. It sets the days until Safety Case files and your team's responses expire, and it sets how long an expired, replaced, or deleted file remains as an earlier version, which is the same number of days again. A summary's earlier version stays at most 3 days. Deleting all versions of a file removes it at once.